**Q: I was going to call my custom Agent Skill `Claude_Report_Builder` and fill in the description later. Any problem uploading that to the Claude API?**

Several. Both fields sit in the YAML frontmatter of the Skill's `SKILL.md` file, and each has rules.

The `name` allows only lowercase letters, numbers and hyphens, up to 64 characters. It can't contain XML tags or the reserved words `anthropic` and `claude`. Your choice has capitals, underscores and a reserved word; `report-builder` would pass.

The `description` can't be left blank. It must be non-empty, no longer than 1,024 characters, and free of XML tags. Write it before uploading, because the name and description are the metadata placed in the system prompt when a request uses the Skill.